**Code review: a resource helper for Claude Managed Agents (Python SDK)**

A pull request adds a helper that changes the resources attached to existing sessions in Claude Managed Agents (beta). It maps actions to SDK methods, where `client` is the Python SDK client:

```python
resources = client.beta.sessions.resources

ACTIONS = {
    "attach": resources.create,
    "show": resources.retrieve,
    "change": resources.update,
    "list": resources.list,
    "detach": resources.delete,
}
ATTACHABLE = {"file", "github_repository", "memory_store"}
```

**Comment 1: wrong method name.** Session resources use `add`, not `create`. The `attach` entry should be `resources.add`, which corresponds to AddResource, `POST /v1/sessions/{session_id}/resources`.

**Comment 2: `memory_store` does not belong in `ATTACHABLE`.** This helper works on sessions that were created earlier. A memory store can be attached solely at session-create time, and AddResource covers just `file` and `github_repository`. Move memory store handling into the code that creates the session.

**Comment 3: the helper ignores the environment type.** For a session in a self-hosted environment, `file` and `github_repository` are rejected, and `memory_store` at creation is the only accepted resource. The `attach` action should be skipped for those sessions.

**Comment 4: the other four entries are right.** `list` maps to `GET /v1/sessions/{session_id}/resources`. The remaining three share the path `/v1/sessions/{session_id}/resources/{resource_id}`: `retrieve` is a `GET`, `update` is a `POST`, and `delete` is a `DELETE` that removes the resource from the session.

Corrected version:

```python
ACTIONS = {
    "attach": resources.add,
    "show": resources.retrieve,
    "change": resources.update,
    "list": resources.list,
    "detach": resources.delete,
}
ATTACHABLE = {"file", "github_repository"}
```